The Unreal Engine Skills plugin for Claude Code exposes hundreds of tools for working in Unreal Editor, grouped into 30+ toolsets and made available through Unreal's ToolsetRegistry. Its claude.com marketplace listing names actors, blueprints, materials, Niagara, Control Rigs, Sequencer, State Trees, widgets, the Gameplay Ability System and automation testing among the areas covered, and notes that there are more beyond these.